`MessageNewParams.MaxTokens` can be left out of a struct literal in the Anthropic Go SDK without triggering any client-side error. The SDK performs no check that required body or query fields were filled in, so the unset field is serialized as `0`. The Claude API can accept that value, and the reply then carries no output. Give the field a value in every message request:

```go
params := anthropic.MessageNewParams{
	Model:     anthropic.ModelClaudeOpus5_6,
	MaxTokens: 1024, // if omitted, the SDK sends 0
	Messages: []anthropic.MessageParam{
		anthropic.NewUserMessage(anthropic.NewTextBlock("What is a quaternion?")),
	},
}
```